The `morning-plant-pulse` skill in Claude for Manufacturing requires no connectors and runs on the export folder alone. It reads planning, production and maintenance exports, in CSV or XLSX form, from the M365 export folder. Where the ERP is connected (NetSuite or Infor M3), it reads standard cost and open work orders from there. Maintenance work orders in progress come from a connector to the CMMS, the plant's maintenance management system, or else from the maintenance export.